**Q: My app crashed and I'm new to debugging with Claude Code. What should I actually paste in?**

Anthropic's guide on scaling agentic coding recommends two kinds of information. The first is comprehensive error detail: instead of "it crashed," give the full error message, the stack trace and the specific action that triggered it. You can copy terminal output, browser console errors or IDE error panels directly into the Claude Code session. The second is your environment, meaning the operating system, language versions, framework details and relevant dependencies. The guide says Claude Code needs to understand your technical stack to provide accurate solutions. Both steps help close what it calls the context gap, the shortfall left by vague problem descriptions.